With `client.messages.count_tokens` in Anthropic's Python SDK, a client tool is included in the count once its definition (a `name`, a `description` and an `input_schema`) appears in `tools`. Anthropic's weather example on `claude-opus-5-6` yields `{ "input_tokens": 403 }` for the tool and the user message together.

```python
client = anthropic.Anthropic()

response = client.messages.count_tokens(
    model="claude-opus-5-6",
    tools=[
        {
            "name": "get_weather",
            "description": "Get the current weather in a given location",
            "input_schema": {
                "type": "object",
                "properties": {
                    "location": {
                        "type": "string",
                        "description": "The city and state, e.g. San Francisco, CA",
                    }
                },
                "required": ["location"],
            },
        }
    ],
    messages=[{"role": "user", "content": "What's the weather like in San Francisco?"}],
)
print(response.json())
```